After checking lane availability, a bowling alley's booking assistant has to hand the answer back to the model. The developer, trying Claude via the OpenAI Python SDK, wants the smallest valid message and starts deleting fields.

Anthropic's OpenAI SDK compatibility layer accepts results in two roles. A `tool` message carries `tool_call_id` and `content`, which may be a string or an array of `text` parts. Its `name` is ignored and can be dropped. A `function` message takes string `content` and must include `name`, even though the value is ignored.

```python
tool_result = {"role": "tool", "tool_call_id": call_id, "content": "Lanes 4 and 7 are free at 19:00."}

function_result = {"role": "function", "name": "check_lanes", "content": "Lanes 4 and 7 are free at 19:00."}
```

In the first line, `call_id` holds the ID of the call being answered.